An Anthropic SDK running in an Idira Secure Workload Access (SWA) workload has to learn which federation rule to use and where spiffe-helper writes the JWT-SVID, the workload's identity token. In file-based Workload Identity Federation for the Claude API, environment variables supply both:

| What the SDK needs | Variable |
| --- | --- |
| Token path, `/run/swa-agent/anthropic/token` | `ANTHROPIC_IDENTITY_TOKEN_FILE` |
| Federation rule's ID | `ANTHROPIC_FEDERATION_RULE_ID` |
| Organization's ID | `ANTHROPIC_ORGANIZATION_ID` |
| Anthropic service account's ID | `ANTHROPIC_SERVICE_ACCOUNT_ID` |
| Workspace's ID | `ANTHROPIC_WORKSPACE_ID` |

All five are set on the workload itself.